**Repeating a workspace removal on a federation rule in the Claude API**

Repeating a request that takes a workspace off a workload identity federation rule in the Claude API produces the same effect as a single request, because removal is idempotent. The `workspace_id` field of the response reports the tagged ID of whichever workspace the delete request named. The call with this behavior is the Remove Federation Rule Workspace endpoint:

```http
DELETE /v1/organizations/federation_rules/{federation_rule_id}/workspaces/{workspace_id}
```